Three client projects start within weeks of each other at Sofia's engineering consultancy, and she has only one structural specialist. She needs to see which projects are staffed and where things will jam.

In the capacity-plan skill of Anthropic's Operations plugin, the output template addresses this in two sections. Upcoming Demand is a table of projects with start, end, resources needed in FTEs (full-time equivalents), and whether the need is covered or a gap:

```markdown
| Project/Initiative | Start | End | Resources Needed | Gap |
|---|---|---|---|---|
| [Project] | [Date] | [Date] | [X FTEs] | [Covered/Gap] |
```

The Bottlenecks section lists any skill or role that is oversubscribed and any time period with a crunch. Sofia's lone specialist and her overlapping start dates are the kind of items it holds when she runs `/capacity-plan`.